**Q: I've been following the claude-for-manufacturing contracts for a while. As I recall, version 3 of the variant manifest only trimmed the list of CAD backends. Is that all it did?**

Yes, that was the whole change. Version 3 of the claude-for-manufacturing variant manifest contract, dated 2026-10-13, removed the second CAD backend from the allowed values of `cad_backend`, the header field naming the CAD tool behind the variants. That backend had never been wired up, and nothing else in the contract changed. A version 2 manifest that still carries the removed value is read under the contract's missing-behavior rules for the consumer, `trade-study-report`. Under those rules the skill reads the rows as given and says the named backend is not one the plugin supports.